Before launch, a solo developer of a screenplay feedback app wants a back-of-envelope cost for one review on Claude Opus 5.5 (`claude-opus-5-5`). Its list prices per million tokens, written as Python constants, are:

```python
INPUT_PER_MTOK = 4.00
CACHE_READ_PER_MTOK = 0.20
OUTPUT_PER_MTOK = 20.00
```

Cache reads are input tokens served from the prompt cache. On Claude Opus 5.5 they cost 0.05x the input price, and that multiplier differs by model, so all three prices must change for another model.

Suppose a review uses 50,000 uncached input tokens, 400,000 cache-read tokens, and 10,000 output tokens. That is $0.20 plus $0.08 plus $0.20, or $0.48. Cache writes are billed separately, at 1.25x the input price for the 5-minute duration and 2x for the 1-hour duration. List prices change over time, and fast mode requests use twice the standard token prices.